**Setup block and runtime block in a Claude Managed Agents integration**

Setup and runtime are the two clearly separated parts of integration code for Claude Managed Agents. Setup defines the resources: the agent (tools, skills, model, system prompt) and the environment (the sandbox), written as files and synced with `ant apply`. Runtime code runs sessions, each of which is one run of the agent. It creates the session, opens the event stream, sends the kickoff and handles events. The IDs that runtime needs come from setup.